**Q: So the meter keeps running during a long background MCP call in Claude Managed Agents?**

It does. Anthropic bills you for session runtime for as long as an MCP Task runs. An MCP Task is the background job an MCP server can use for a long call in Claude Managed Agents, and it may last up to 24 hours, so a task that runs for six hours means session runtime is billed across those six hours. During that time the agent keeps working and replying to your messages, and it receives the result once the task finishes. Anthropic stated this billing rule when it announced the beta on December 9, 2026.